**When a background session is waiting on you**

A Claude Code background session pauses when it asks you a question, needs a permission decision, or raises another prompt that only you can answer. Examples of such prompts include the sandbox asking whether to allow a network host and an MCP server requesting input. Commands that only work with a terminal attached, like the `/mcp` settings list or `/install-github-app`, keep an unattended session waiting in the same way. Agent view (`claude agents`, in research preview) marks all of these cases with a yellow icon, and the state is called Needs input.